The `/claim-chart` skill in Anthropic's claude-for-legal repository warns that verbatim evidence from adversarial sources can contain strings a spreadsheet will execute as formulas, such as:

```
=HYPERLINK(...)
=cmd|...!A1
+WEBSERVICE(...)
```

It lists opposing counsel's contentions, competitor product manuals, third-party prior art, scraped web pages, deposition transcripts and discovery productions as such sources. These strings can turn the chart into a data-exfiltration or remote code execution (RCE) vector when an attorney opens it. RFC 4180 quoting alone does not defeat this, because the leading `=` is still interpreted.